Timestamps in the logs of a crossword-clue generator show uneven gaps between repeated calls to Claude. The C# developer suspects a bug and considers adding a fixed sleep before each new attempt. The gaps match how the Anthropic C# SDK spaces out its automatic retries.

When the SDK retries an error such as 429 Too Many Requests or a 5xx server error, it picks the delay in one of two ways. If the response includes a `retry-after` header, the SDK waits as long as that header says. Otherwise it applies a short exponential backoff, meaning a delay that grows from one attempt to the next. Either path runs inside the SDK, so those retries need no hand-written pause. By default this waiting happens for up to two retries, three attempts in total.